**Should I wait for a signature on partial thinking?**

*Still learning this. My `claude-opus-5-6` turn paused in the middle of its thinking. Did the signature get lost, and is the response damaged?*

Nothing was lost. With Resumable Messages (beta) on the Claude API, a turn can pause partway through a `thinking` block, and a block in that state has no signature. The signature arrives only when the block completes. Resume the turn with its resumption token and expect the signature once the block is finished. If the SDK resumes automatically and hands the turn back because it reached your limit or has no token, the unfinished block is in `incomplete_content`, and `content` can be empty.